One call in an application may deserve quicker output while the others stay at standard pricing. The Claude Messages API allows this because the choice is made on each request. This example uses the Anthropic Python SDK to get faster generation from Claude Opus 5.5:

```python
client = anthropic.Anthropic()

response = client.messages.create(
    model="claude-opus-5-5",
    max_tokens=4096,
    speed="fast",
    messages=[
        {"role": "user", "content": "Draft a migration plan for our database"}
    ],
)

for block in response.content:
    if block.type == "text":
        print(block.text)
```

The `speed="fast"` argument activates fast mode, billed at a premium. Some models also require the beta header `fast-mode-2026-02-01`, so check that before swapping in another model.